**Annotated Python: writing a review file for Claude eval inputs**

Before an eval for a Claude-powered app is run, its owner reviews the input cases. The default review format is a markdown file that opens with a table of `id`, `tags`, `expected` and the path of any attached file, followed by one section per case holding the input text in a fenced block.

The fence needs care. Real inputs can contain their own backticks, and a line of them could end the block early. Each fence must therefore be longer than the longest backtick run in that case's text. This Python helper computes it:

```python
import re

TICK = chr(96)  # the backtick character

def fence_for(text):
    runs = re.findall(TICK + "+", text)
    longest = max((len(r) for r in runs), default=0)
    return TICK * max(3, longest + 1)

def case_section(case_id, text):
    fence = fence_for(text)
    return f"## {case_id}\n\n{fence}\n{text}\n{fence}\n"
```

A case with four consecutive backticks gets a five-backtick fence.

Markdown is the output here for a safety reason. Inputs taken from transcripts, tickets and logs are untrusted text. Dropping them into a hand-written HTML template would let a `<script>` tag inside a support ticket execute in the reviewer's browser. The one HTML route is the eval report builder, which escapes, sanitizes and sandboxes case text in its `report.html`, and it applies when the cases are already in the eval's results row shape.

Producing the file does not finish the step. Work pauses until the owner has read it and confirmed that the cases reflect real traffic, with nothing obvious missing and nothing irrelevant. If the reply includes a reservation, fix it, regenerate the file and ask again. That approval is the reason the owner will believe the eventual score.